The head of a customer support team suspects that a Claude Managed Agents deployment adds house instructions to every session, and he asks whether those instructions might include a screenshot. In the Anthropic Terraform provider's `anthropic_beta_deployments` data source, they cannot. The attribute `items.initial_events.system_message.content` is a list of system content blocks to append, and it is text-only.

The list sits inside `initial_events`, the events sent to each session immediately after creation. Each block has one attribute, `text`, and the string with the wording is nested one level further down, in a field that is also named `text`. The full path to the words is therefore `items.initial_events.system_message.content.text.text`. All of these attributes are read-only. Image and document blocks belong to a different event, `user_message`.